A developer at a tutoring company has been asked to connect the booking system to Zoom, and she wants the basic rules for addresses and identifiers in one place before she writes any code. She works with Claude and has the Zoom Plugin installed.

The Zoom Plugin is a partner-built Claude plugin for planning, building and debugging Zoom integrations, kept in Anthropic's knowledge-work-plugins GitHub repository. Its rest-api skill includes a reference called API Architecture, at `partner-built/zoom-plugin/skills/rest-api/concepts/api-architecture.md`. That file describes itself as the core design patterns for the Zoom REST API and covers base URLs, regional routing, identifiers, time formats and request conventions. For her project, it explains which address to call, when to write `me` in place of a user ID, and how a Meeting ID differs from a UUID.